**My understanding is that Solve Intelligence ran its own tests before settling on Claude instead of going by which model had the best name. True?**

Yes. Because legal accuracy was the bar, Solve Intelligence could not choose on reputation, so it tested candidate models on real patent work where the answers were already known. The grading came from people who had done that work themselves: registered patent attorneys and professionals make up more than a third of the company's team. A model earned its place only by getting the work right. According to Anthropic's case study on Solve Intelligence, the evaluation was not a one-time gate, and every new model still has to face the same tests.